`/claude-for-msft-365-install:manifest` is the command in Anthropic's claude-for-msft-365-install plugin that generates the customized manifest XML for the Claude Office add-in. Once its script has written `manifest.xml`, the command tells Claude to ask the admin whether this file replaces an existing deployment. If the answer is yes, `<Version>` must be edited so that its fourth segment is higher than the value the admin last deployed. For a first deployment, the version that comes with the template can stay as it is.